**Design note: how a tool call moves between your server and Claude on Amazon Bedrock**

**Division of labor.** Tool use is an exchange between two parties, your server and Claude. You write tool functions, which in the Claude with Amazon Bedrock course are plain Python. Claude decides when it needs additional information to help the user, and at that point the function is executed. The result goes to Claude, which draws on it to formulate the response.

**Code pieces in flow order.** Four pieces of code mark the stages of the exchange:

1. The JSON schema, which accompanies the call to Claude.
2. The ToolUse part, at the stage where Claude requests the tool.
3. The tool function, which your server runs.
4. The ToolResult part, at the stage where the results go back to Claude.

**Build order differs from flow order.** The developer's process has five steps, and it begins with the function: write the tool function, create its JSON schema specification, call Claude with that schema, run the tool on Claude's request, and return the results to Claude. The function is therefore written first but appears third in the flow, while the schema is written second but comes first in the flow.

**Supporting code.** The course's Python setup connects to Amazon Bedrock by creating a `boto3` client for `bedrock-runtime`. It then defines `add_user_message`, `add_assistant_message` and `chat` as helper functions.